**The `commands` key in `.claude-plugin/plugin.json`**

`commands` is an optional key in a Claude Code plugin's manifest, `.claude-plugin/plugin.json`. When it is set, Claude Code reads it instead of scanning the `commands/` folder. The value takes one of three forms: a path, an array of paths, or an object that maps each command name to either a `source` file or inline `content`. An author needs the key only to keep command files somewhere other than `commands/`, or to define a short command without a separate Markdown file.